**Code Review charges after the approvals policy is gone**

Billed reviews can still appear after a repository's policy files are deleted. Code Review falls back to its own settings at that point, and the reviews it runs carry a charge. What does end are the runs that the policy itself started. The same holds when Claude Approvals is turned off for a repository or organization. Either route has a set sequence: review GitHub's stale-approval handling, drop the required check, switch Approvals off, and finally dismiss Claude's reviews.